**Previous cards in Claude's payment method list**

A previous card is not deleted when the card on a web-purchased Claude Pro, Max, or Ultra subscription is changed. It stays saved and usually remains visible among the payment methods in Settings > Billing until someone removes it. Depending on the account, Anthropic may charge a saved card if the default card is declined, so any card that should not be billed needs to be removed.